Whether each account's posts read as one recognizable author is part of Voice Consistency, a dimension of the social-media audit in the Antwork plugin for Claude, and `antwork-voice-analyst` is the agent responsible. The copy itself is checked under Content Quality for AI "tells", fit within character limits, hashtag use, the presence of a CTA (call to action) and the strength of the hook. That dimension belongs to `antwork-content`.